Compartment IDs are how an AWS KMS key policy can name workspaces when you use Anthropic's customer-managed encryption keys (CMEK). Every workspace receives one from Anthropic for encryption, and it takes the form of a UUID. It is a different value from the workspace ID, which begins with `wrkspc_`, so the two are not interchangeable in the policy.